If the report from hill-climbing a Claude-powered app on a multi-metric eval leads with the wrong score, check the order of the metric list. The rule is fixed: the earliest `binary`-kind metric becomes the headline, and when no metric is binary the first listed one does. With two binary metrics, the intended headline goes ahead of the other. That list is `metrics` in `_state.json`. Together with `perf_fields`, which covers perf columns such as `cost_usd`, it replaces what the report would otherwise infer from the results.